**Q: Will the Claude Console warn me before an edit goes through on a Linked billing app that isn't Active?**

It won't. In the Claude Platform OAuth beta, an app with the status **Testing**, **In review**, or **Not approved** saves edits with no confirmation dialog box, and its status stays the same. A live app with a change in review falls under this behavior as well. Name, homepage, and redirect URI edits save when you click **Save changes**, while a logo saves as soon as you upload or remove it. Be deliberate during a review: Anthropic then reviews the app as you edited it, replacing the version you first sent.